**Q: Can I grab every table from Claude for Government Analytics in one go? And months later, how would I tell what an export covered?**

Outside the **Breakdown** tab, open the **Download** menu on the **Analytics** page and pick **All**. You get a ZIP archive of the current view, with one CSV file per table. The other menu entries download a single table each.

The ZIP archive also contains a file named `export_info.csv` that records the export's context. It includes when the export was made, the organization, the view, the window and its date range, and the time zone the dates are in.